While scanning a list of comparable studies, a study coordinator spots one that closely resembles the trial his team is planning. He wants to know who was allowed to enroll, what was measured and whom to contact.

The `get_trial_details` tool provides this. It is one of the tools of the clinical trials MCP server, which the clinical-trial-protocol-skill in Anthropic's life-sciences repository requires. The tool takes a trial's `nct_id`, an identifier that looks like "NCT04267848", and returns comprehensive details for that specific trial: eligibility criteria, outcomes, study design and contact information.

His three questions map onto those results. Eligibility criteria describe who could enroll, outcomes show what was measured, and contact information says whom to reach. The server's other tool, `search_clinical_trials`, looks across many trials, whereas `get_trial_details` concerns a single one.